Each morning the maker of a birdwatching logbook asks a colleague whether Anthropic has written back about the account prompt that they want newcomers to see in Claude. No message will come: Anthropic doesn't email the result of a review of sign-up from your connector, the Signing in with Claude beta feature that offers a **Continue with Claude** dialog box to people who add a connector.

The answer is in the Claude Console. On the OAuth app's **Settings** tab, under **Connectors**, the connector's row has a **Sign-up with Claude** column with one of four values:

- **Test link only:** only the test page shows the dialog box. An approved connector also reads this until Anthropic turns the dialog box on.
- **In review:** Anthropic is reviewing the connector.
- **Live:** users get the dialog box within about 2 hours.
- **Not approved:** Anthropic support can explain why, and the review can be requested again.